New users of a plugin often face two problems: they don't know what to do first, and they don't know what the plugin can do. Anthropic's law-student plugin addresses both with one offer at the end of setup, asking "Want to see what I can help with?" and, on a yes, presenting a concrete, tailored capability list. A user who stated a concrete first task earlier in the interview doesn't get this step. The instruction is in the `cold-start-interview` skill of the claude-for-legal repository.